**Q: What do the rows under Sessions in Claude for Government tell me? And which one is me?**

Each row in the **Sessions** tab of the Claude for Government web portal stands for one active sign-in, which is what the product calls a session. A row gives you three pieces of information: the kind of application the session is for, how it was established (single sign-on or device pairing, for example), and when it started. To find the one you are working in right now, look for the label **this session**. The remaining rows are your other active sign-ins.